**Q: I'm scripting access groups for our Anthropic organization in Go. What creates a group, and is changing one a PATCH?**

These are RBAC (role-based access control) groups, handled in the Anthropic Go SDK by the beta service `client.Beta.Organization.RBACGroups`. Creating and updating both use POST. `New` takes an `anthropic.BetaOrganizationRBACGroupNewParams` body and sends POST /v1/organizations/rbac_groups. `Update` takes the group's ID string plus an `anthropic.BetaOrganizationRBACGroupUpdateParams` body and sends POST /v1/organizations/rbac_groups/{rbac_group_id}.

```go
var newBody anthropic.BetaOrganizationRBACGroupNewParams
group, err := client.Beta.Organization.RBACGroups.New(ctx, newBody)

var updateBody anthropic.BetaOrganizationRBACGroupUpdateParams
group, err = client.Beta.Organization.RBACGroups.Update(ctx, rbacGroupID, updateBody)
```

Each method returns `(*anthropic.BetaRBACGroup, error)`, which is why one `group` variable can hold either result.